**Q: Wouldn't a wrong credential give me a 401 or 403? All my flagged message reads on Claude Platform return 404, so I assume the messages are gone.**

Not necessarily. On Claude Platform, a Safety Cases API message read (a request to read a flagged message) that's sent with a Developer API key returns 404. The wrong kind of credential can therefore look like a missing message.

Send an access token for flagged messages instead. Also inspect two environment variables, `ANTHROPIC_API_KEY` and `ANTHROPIC_AUTH_TOKEN`, and unset them if they hold other credentials:

```bash
unset ANTHROPIC_API_KEY
unset ANTHROPIC_AUTH_TOKEN
```

After that, try the read again with the access token for flagged messages.